A product manager asks Raj how much of their route-planning assistant's output goes to working things out and how much to the reply that drivers read. Raj logs only one output number per request.

That number, `response.usage.output_tokens`, combines full thinking and final answer when Claude Sonnet 5.5 uses extended thinking on the Claude API. The Claude Cookbook approximates the split with the Anthropic Python SDK: it estimates the answer's tokens as word count times 1.3 across the `text` blocks, then subtracts.

```python
# response from client.messages.create(...)
final_answer_tokens = sum(
    len(block.text.split()) * 1.3
    for block in response.content
    if block.type == "text"
)
print(response.usage.output_tokens - int(final_answer_tokens))
```

In its run at effort `"xhigh"`, 1595 output tokens minus about 518 for the answer left roughly 1077 for thinking. Raj should present his result as approximate, since it rests on a rough word-count estimate.